**Claude Fable 5.2, Opus 5.6, Opus 4.6 and Sonnet 4.6: a shared footprint**

Claude Fable 5.2, Claude Opus 5.6, Claude Opus 4.6 and Claude Sonnet 4.6 have identical platform coverage for background compaction, the Messages API beta that produces a summary while new turns keep arriving. All four are supported on the Claude API, Amazon Bedrock (bedrock-runtime), Claude Platform on AWS, Claude Models on Google Cloud (Google managed) and Microsoft Foundry (hosted on Anthropic). They are missing from the lists for Amazon Bedrock and for Microsoft Foundry (hosted on Azure).